# Interview practice: designing a warehouse agent on a 5.x Claude model

**Scenario.** An agent checks stock levels and reserves items. Claude can request several tools in one response, a feature called parallel tool use. The candidate explains how to build around it.

**Which current models can we pick?**
A complete answer lists `claude-haiku-5-5`; `claude-sonnet-5`, `claude-sonnet-5-5` and `claude-sonnet-5-6`; `claude-opus-5`, `claude-opus-5-5` and `claude-opus-5-6`; `claude-fable-5`, `claude-fable-5-1` and `claude-fable-5-2`; and `claude-mythos-5`, `claude-mythos-5-1` and `claude-mythos-5-2`. `claude-mythos-preview` supports the feature as well.

**We deploy on Microsoft Foundry. Is the feature limited to the Claude API?**
It isn't. Parallel tool use is stable on Microsoft Foundry and on the Claude API. It has the same status on Claude Platform on AWS, Amazon Bedrock, Amazon Bedrock (bedrock-runtime), and Claude Models on Google Cloud in both the Anthropic-managed and Google-managed forms.

**Claude returns three `check_stock` calls and two `reserve_item` calls in one turn. Must all five start together?**
No. The API imposes no execution order on multiple `tool_use` blocks. The application can run them concurrently, take them in the order they appear, or mix the two. A strong candidate adds the exception: batched calls of the computer use tool and the browser use tool must run in order.

**How would you schedule these five?**
The answer should start from what each tool does. Reservations change inventory, so they have side effects and share state, and those are reasons sequential execution might be better. Ordering requirements are the third such reason: if a reservation must follow its stock check, the checks go first. The three checks are independent reads, which are usually safe to run in parallel.